Pull requests to anthropics/anthropic-sdk-ruby target the default branch, which is `main` on the public repository. Contributors should rebase onto the current default branch before asking for review, because a stale base shows up as unrelated "changed" files. The `next` branch belongs to release automation. The repository's CLAUDE.md says not to open PRs against it or push to it, since a commit that lands there outside the release flow breaks the sync.